A product designer and a finance analyst file tickets on the same morning. The designer can't create a whiteboard in Claude, and the analyst can't create a sheet. Osei, who runs internal tools, wonders whether one cause explains both.

Whiteboards and Sheets are two of Anthropic's built-in Artifact types, and each has its own organization setting that lets members create it. The Compliance API reports changes to them separately. In the results of `GET /v1/compliance/activities`, a `ClaudeOrganizationSettingsUpdated` activity lists them in `updates` as `artifact_type_whiteboard_enabled` and `artifact_type_sheets_enabled`:

```json
[
  {"type": "artifact_type_whiteboard_enabled", "previous_value": true, "current_value": false},
  {"type": "artifact_type_sheets_enabled", "previous_value": true, "current_value": false}
]
```

Osei has to look for both types, one per ticket. In each entry, `previous_value` and `current_value` are optional booleans that can be null.